How long does a team have to move sandbox code that sends Messages API requests with a key from the company's second Claude organization? The Claude API accepts that call, and many other restricted ones, before December 14, 2026, so the move out of the sandbox should be finished ahead of that date. The word is "many", not all. The rule belongs to the Claude API restrictions on cloud sandboxes with `limited` networking in Claude Managed Agents (beta).